**Q: I've integrated other video SDKs before. With Zoom's Video SDK for web, which event tells me to show or remove a remote participant's video, and what should the handler do?**

Subscribe to `peer-video-state-change` on the client. The pattern in the partner-built Zoom plugin's web troubleshooting guide (anthropics/knowledge-work-plugins) branches on `payload.action`. When the action is `'Start'`, the handler attaches that user's video and appends the returned element to a container. For any other action, it detaches the video.

```javascript
client.on('peer-video-state-change', async (payload) => {
  if (payload.action === 'Start') {
    const element = await stream.attachVideo(payload.userId, VideoQuality.Video_360P);
    container.appendChild(element);
  } else {
    await stream.detachVideo(payload.userId);
  }
});
```

Here `stream` is the object returned by `client.getMediaStream()` after `join()` completes, and `payload.userId` identifies the participant.